**What goes into `messages` for a follow-up? Only the text?**

*Python SDK, advisor tool. I've been saving just the final text of each reply.*

Append all of `response.content`, which includes any `advisor_tool_result` blocks, then the new user message. Repeat the call with the same arguments. The advisor tool is in beta, so use `client.beta.messages.create` with the beta header. In this example `claude-sonnet-5` is the executor doing the work and `claude-opus-5-6` is the advisor it consults.

```python
client = anthropic.Anthropic()

tools = [{"type": "advisor_20260301", "name": "advisor", "model": "claude-opus-5-6"}]
messages = [{"role": "user", "content": "Design a retry queue in Rust. Keep it brief."}]

response = client.beta.messages.create(
    model="claude-sonnet-5",
    max_tokens=16000,
    betas=["advisor-tool-2026-03-01"],
    tools=tools,
    messages=messages,
)

messages.append({"role": "assistant", "content": response.content})
messages.append({"role": "user", "content": "Now add a dead-letter path."})

response = client.beta.messages.create(
    model="claude-sonnet-5",
    max_tokens=16000,
    betas=["advisor-tool-2026-03-01"],
    tools=tools,
    messages=messages,
)
```